**Q: Our cost model for the Claude API is just input and output tokens. That covers the code execution tool too, doesn't it?**

Not fully. The code execution tool, which lets Claude run code in a sandbox container, has a second charge besides tokens: container time. That time is billed at an hourly rate once you go beyond a free monthly allowance, and the pricing page has the details. At small scale, such as a single pandas query against an uploaded CSV, the container charge is negligible. If your application leans on code execution heavily, add container time to your accounting, because a comparison that counts only tokens leaves it out.